Rosa owns a small chain of pottery studios. Her customer list, her newsletters and her notes on corporate bookings all live in ActiveCampaign, and she would like to work on them from inside Claude, where she already does much of her writing.

The ActiveCampaign plugin, listed in the Claude marketplace, fits that need. Its listing describes it as marketing automation, CRM (customer relationship management) and email marketing powered by ActiveCampaign. With it, Rosa can manage four kinds of things from Claude: contacts, campaigns, automations and deals. She can also get AI-powered marketing insights there. The plugin's marketplace page, https://claude.com/marketplace/plugins/activecampaign, has an "Add to Claude" link for adding it.